`Component inventory` is a section in the output of the Claude Code shell command `claude plugin details`. It lists five kinds of components that the plugin contains: skills, agents, hooks, MCP servers, and LSP servers. Before this section, the command prints the plugin's identifying information, which consists of its name, version, description, and source.

```bash
claude plugin details formatter
```